Suppose a teammate has AI write up what was decided in a meeting, or has it change an entry on the calendar. If that action shows up for all the people and all the agents working in the team's shared space, the team has moved past solo AI use. Claude Academy's lesson "Why multiplayer AI matters" describes this shared visibility as a feature of multiplayer AI, the mode in which humans and agents work alongside one another with common context.